Three agents, one command and six further components make up a blockchain data plugin in the Claude marketplace. Writing SQL falls to the `sql-expert` agent, product questions to `docs-expert` and dashboards to `dashboard-builder`, while the command is `/allium-query`. The six components cover investigation (`allium-investigation`), bridges (`bridge-analysis`), dashboards (`dashboard-design`), choice of data source (`data-matching`), exchange data (`dex-analysis`) and charts (`explorer-visuals`). All ten belong to the Allium plugin.